**Q: I got the notice that Dispatch in Claude Cowork is going away. Will my memory and chats get moved somewhere automatically?**

No. Your Dispatch memory and chats stay put unless you decide to move them. Dispatch, the retired beta feature for messaging Claude from your phone so it could work on your computer, gives you at least 30 days from the time the notice appeared in Dispatch to act. In that window you can copy the data to a project, download it, or do both. Which choices you see depends on your plan and on any restrictions your organization has. Copying and downloading both leave the original data in Dispatch unchanged, and neither deletes it.